**The open standards behind the Access Transparency transparency log**

Anthropic maintains a tamper-evident transparency log of Access Transparency events for each organization that has the feature enabled. The log is in beta, is served through the Compliance API, and rests on public specifications at three layers.

At the lowest layer is the leaf, the entry that an event becomes when it is appended. Leaves use RFC 8785, the JSON Canonicalization Scheme. A canonical form matters because a verifier rebuilds a leaf from the event it was served and needs to arrive at the same bytes the log committed to.

The middle layer is the tree and its proofs. RFC 9162 defines the algorithms for the Merkle tree, the hash structure whose root commits to all entries, and for two kinds of proof. An inclusion proof shows that a given event is committed in the log. A consistency proof shows that a later log still extends an earlier one, with the old entries unchanged and in the same order.

The top layer is what travels over the network. C2SP tlog-tiles (https://c2sp.org/tlog-tiles) and C2SP signed note (https://c2sp.org/signed-note) together define the wire formats for tiles, entry bundles and checkpoints. Tiles are static, cacheable files of hashes and entries, and a checkpoint is the operator's signed statement committing to the log's contents at that point.

Organizations that prefer a ready-made tool can use `axt-verify`, the open-source verifier that Anthropic hosts at https://github.com/anthropics/axt-verify.